Passing an explicit URL to `git push` in a lifecycle hook doesn't guarantee where the push lands on a Claude Code self-hosted runner (Team and Enterprise public beta). The runner pins only some git settings, from v2.1.280 on, and everything else still comes from configuration files, session-writable ones included. A program named in those files can also execute with the privileges of the `checkout` or `post-session` hook. The settings left open include filter drivers, credential helpers and `url.*.insteadOf` rewrites.